Text written as an artifact in a Claude Enterprise chat and text stored as a project document are retrieved through different Compliance API endpoints. Holding the ID of a `project_doc` attachment, call Get project document content for the plain text, or Get project document metadata when the text isn't needed. Holding a `version_id` from a message's `artifacts` array, call Download artifact content to read that version, or Get artifact metadata for its metadata alone.